**Q: My session paused, I ran my function, and I have a Python dict with the answer. Do I send it back as a normal user message?**

No. Claude Managed Agents has a dedicated event type for this, `user.custom_tool_result`. Send it with `client.beta.sessions.events.send` from the Anthropic Python SDK's beta surface, and serialize the dict to JSON text:

```python
import json

client.beta.sessions.events.send(
    session_id=session.id,
    events=[
        {
            "type": "user.custom_tool_result",
            "custom_tool_use_id": event_id,
            "content": [{"type": "text", "text": json.dumps(result)}],
        }
    ],
)
```

The value of `custom_tool_use_id` is the ID of the `agent.custom_tool_use` event in which the agent called your tool. You find the IDs that await an answer in `ev.stop_reason.event_ids` on the `session.status_idle` event whose stop reason is `requires_action`.